**I've piled up a bunch of test sessions while experimenting with Claude Managed Agents. Which TypeScript calls let me see them and clean up?**

Three beta methods under `client.beta.sessions` in the TypeScript SDK cover this. `list()` returns sessions and can be called with no arguments. `delete(sessionId)` deletes one session, and `archive(sessionId)` archives one.

```typescript
// List sessions
const sessions = await client.beta.sessions.list();

// Delete a session
await client.beta.sessions.delete("sesn_011CZxAbc123Def456");

// Archive a session
await client.beta.sessions.archive("sesn_011CZxAbc123Def456");
```

Deleting and archiving are separate methods, and each takes the session ID directly as its argument. The ID shown is an example, so replace it with the ID of the session you want to act on. `client` is an `Anthropic` instance from `@anthropic-ai/sdk`.